**Q: We have several accounts under one AWS organization and pass Claude Fable 5.2 conversations between them. Do we need to register them somewhere so the reasoning carries over?**

No registration is needed, because accounts in the same AWS organization are linked automatically. The same is true for accounts that share a Claude Platform parent organization or a Google Cloud organization.

Linking matters on Claude Fable 5.2, Claude Mythos 5.2, Claude Sonnet 5.5, and Claude Haiku 5.5, where a thinking block (the encrypted record of Claude's reasoning) can be read only by the account that created it or a linked account. If thinking arrives from an unlinked account, the API drops it without an error, and the following response may be slower and use more tokens.